`anthropic.claude-opus-4-6-v1` is the Amazon Bedrock model ID for Claude Opus 4.6, and it is the final Bedrock ID to end in `-v1`. Anthropic stopped using the suffix beginning with Claude Sonnet 4.6, whose Bedrock ID is `anthropic.claude-sonnet-4-6`. Later models have no suffix either, as `anthropic.claude-opus-4-7` (Claude Opus 4.7) and `anthropic.claude-opus-5` (Claude Opus 5) show.